It is a student's first week interning at a marketing agency. He has an API key in `ANTHROPIC_API_KEY` and an agent identifier in `AGENT_ID`, and he wants to check from the terminal that he can read the agent's details before writing any application code.

A single curl call to Get Agent does this. Get Agent is the beta Managed Agents endpoint of the Claude API that retrieves one agent by ID:

```bash
curl https://api.anthropic.com/v1/agents/$AGENT_ID \
    -H 'anthropic-version: 2026-10-21' \
    -H 'anthropic-beta: managed-agents-2026-04-01' \
    -H "Authorization: Bearer $ANTHROPIC_API_KEY"
```

The host is `api.anthropic.com`, the agent ID ends the path, and the key travels as a bearer token in the `Authorization` header. A 200 response holds the agent as JSON. This form is for the Claude API; Claude Platform on AWS and Google Cloud (Anthropic managed) use different URLs and authentication.